**A supervisor's decision that the model skipped**

Shift rosters for a restaurant group are drafted by an agent on Claude Opus 5.6. When a manager approves overtime in the dashboard, the application posts the bare text "Overtime approved for Saturday" after the latest tool results, and sometimes the roster ignores it.

On Claude Opus 5.6, a mid-conversation system message (a `"role": "system"` entry in the Claude Messages API `messages` array) placed after tool results should begin with a line that introduces its text. Lacking one, the model might disregard content such as a decision or a handoff note. The opener depends on the origin of the text. For text from the application, use "This app received the following while you were working." For the end user's own words, use "The user sent the following message while you were working."

```json
{
  "role": "system",
  "content": "This app received the following while you were working. Overtime is approved for Saturday."
}
```